**Giving Claude a channel for reports between waits**

Reports that Claude writes just before calling `wait` don't always reach a Claude API application as `text` blocks. An application that has to show them offers Claude another route. It adds a tool for messaging the user to `tools` in the very first request, the same timing that the wait tool needs. Its system prompt asks Claude to send such reports through that tool and to answer in ordinary text once no call is running. This is a send-to-user tool; the sample in the Prompting Claude Fable 5 guide isn't tied to that model.